The AWS Web Search plugin for Claude supports a domain blocklist, meaning a list of blocked web domains. Administrators can set it on the AgentCore Gateway, the gateway in the user's own AWS account through which the plugin's searches run. Once set on the gateway, the blocklist applies to every search.